CMEK organizations face a limit on structured outputs, the Claude API feature that holds output to a JSON schema. With Claude Fable or Claude Mythos models, both halves of the feature are unavailable: strict tool use (`strict: true`) and JSON outputs (`output_config.format`). A request from such an organization to one of those models should leave out `strict` and `output_config.format`. The application then checks Claude's output against the expected shape in its own code.